A developer who wants to inventory or publish plugins in a Claude Enterprise organization needs a credential from the organization's primary owner, who creates scoped keys. For Plugins API calls, `read:plugins` covers `GET` requests, and `write:plugins` covers `POST` and `DELETE` requests. The credential that carries these scopes is an Enterprise Admin API key.